**Q: Some of our developers run native Linux and others run Claude Code inside WSL. What path do the Claude for Government managed settings use on each?**

Both use the same path. On Linux, put the managed settings file here, which requires root:

```text
/etc/claude-code/managed-settings.json
```

Claude Code running inside Windows Subsystem for Linux (WSL) reads that identical path inside each distribution. The exception is when you add `"wslInheritsWindowsSettings": true` to the machine-level Windows policy or file, in which case Claude Code inside WSL reads the Windows settings first and the distribution needs no file.

The file carries the administrator-enforced keys that connect Claude Code to Claude for Government, where the tool is in early access.